**I'm setting up a Zoom app that works with tasks. I assumed there's one tasks scope that covers every endpoint, so I can request it and move on. Is that right?**

That assumption doesn't match how the Zoom plugin's Tasks reference, in Anthropic's knowledge-work-plugins repository, describes things. A scope is a named permission that an app requests, and the reference says that for the Zoom Tasks API these names are defined per operation and are frequently granular. The reference itself lists no scope names. Its advice is to open the Zoom API Hub page for each operation you plan to call, such as `createTask` or `addComment`, and confirm the exact scopes there before you implement anything.